**Glossary for Claude Tag in Terraform**

**Claude Tag API.** The interface for Claude's settings in Slack channels and workspaces. It is a beta (header `experimental-claude-tag-2026-10-21`) that is available to Claude Enterprise organizations and no others.

**`anthropic_beta_claude_tag_*` resources.** The resource types in Anthropic's Terraform provider that call the Claude Tag API on your behalf. With them you declare Slack channel and workspace settings in HCL, or import settings that already exist.

**Complete settings.** The rule by which these resources are read. One resource stands for the whole configuration of one channel or one workspace, so leaving a setting out tells Terraform to clear it.

**Inherited value.** The value that applies once a setting has been cleared. A channel whose own value is gone can take the workspace's value, for example.

**Reply mode.** A channel setting, and the single exception to clearing: Terraform does not clear it when the resource leaves it out.

**Slack IDs.** Identifiers issued by Slack, such as `T01ABCD2EFG` for a workspace and `C0123456789` for a channel. They appear in the `slack` attribute of `anthropic_beta_claude_tag_slack_channel` and in the `find_one_by` argument of the `anthropic_beta_claude_tag_slack_workspace` data source.

**`slch_` ID.** Claude Tag's identifier for a channel, for example `slch_011CZkZmRt4vNq8sHbYw2KdX`. It is the `id` in an `import` block for that channel and is not interchangeable with the channel's Slack ID.

**`slws_` ID.** Claude Tag's identifier for a workspace. It has two uses in Terraform: the `id` in a workspace's `import` block, and the `id` of the `anthropic_beta_claude_tag_slack_workspace` resource.